The console on a self-hosted Claude Managed Agents server is a webpage that the server serves by default, and you can turn it off. It shares the address and port used for API requests, `127.0.0.1:8400` unless you change `server.addr`. Loading the page takes no credential, so anyone who can reach that address can open it. Doing anything in the console requires the person to sign in through your identity provider.